**I was told a Claude Code plugin won't load at all unless it has a plugin.json. Mine is just a folder of commands. Do I really need one?**

No, that's mistaken: the manifest is optional. When a plugin has no `plugin.json`, Claude Code looks through the standard layout, meaning the default locations for each kind of component, and loads whatever it finds there.

The one thing you might wonder about is the name, since no file declares it. Claude Code takes the plugin name from the marketplace entry. If you load the plugin with `--plugin-dir` instead, the directory name becomes the plugin name.